Launch morning is close for a forestry company's internal equipment-booking assistant. The team lead wants to be able to read back through conversations afterward and assumes the records can be switched on whenever someone asks for them.

They can't be produced after the fact. In a workspace that uses Enterprise Frontier Safeguards (EFS), in beta on Claude Platform, Transcripts, which Anthropic sends for your team to read, depend on the Compliance API. A request sent while the Compliance API is off has no Transcript, so the team can't review it later.

Accepting the EFS terms turns the Compliance API on for the organization. Still, verify that it is on before the first request goes out, and keep it on. To receive Transcripts in your own bucket, select it under **Safety Case and Transcript storage** on the Claude Console's Data retention page.